`defer_loading: true` and `cache_control` are mutually exclusive on one tool definition in the Claude API. The first holds a tool back until tool search discovers it, and the second places a prompt cache breakpoint. A definition with both causes a 400 response. The tool below is deferred, so it cannot take `cache_control`, and the breakpoint has to sit on a non-deferred tool:

```json
{
  "name": "my_tool",
  "description": "Full description here",
  "input_schema": {
    "type": "object"
  },
  "defer_loading": true
}
```